**Q: Using Claude Models on Google Cloud (the Anthropic managed offering). Which do I need for usage analytics: `org:admin` or `read:analytics`?**

Neither. On Claude Models on Google Cloud (Anthropic managed), requests to the Usage and Cost Analytics API, currently in beta, are authenticated with the platform's own credentials. Claude Platform on AWS works the same way, with that platform's credentials.

The two scopes you named belong to the other setups. An access token with `org:admin` is one of the Admin API credentials that Claude Console organizations can send, alongside a Console Admin API key. A key with `read:analytics` is what a Claude Enterprise organization's primary owner creates in claude.ai. On the two cloud platforms, platform credentials take the place of both.